**Q: I'm on Windows and work in PowerShell. What's the equivalent of the curl check for the LLM gateway I want to use with Claude Code?**

Use `Invoke-RestMethod` to send a one-token request directly to the gateway. Set `$env:ANTHROPIC_BASE_URL` and `$env:ANTHROPIC_AUTH_TOKEN` in the session first, because the command reads them from the shell, not from a Claude Code settings file:

```powershell
Invoke-RestMethod -Method Post -Uri "$env:ANTHROPIC_BASE_URL/v1/messages" `
  -Headers @{ "Authorization" = "Bearer $env:ANTHROPIC_AUTH_TOKEN"; "anthropic-version" = "2023-06-01" } `
  -ContentType "application/json" `
  -Body '{"model": "claude-sonnet-4-6", "max_tokens": 1, "messages": [{"role": "user", "content": "."}]}'
```

When your gateway wants its key in the `x-api-key` header, swap the `"Authorization"` hashtable entry for `"x-api-key" = "$env:ANTHROPIC_API_KEY"`.